**Questions and answers: what a confirmation protects with Managed Agents async tools**

These answers concern Claude Managed Agents (beta, header `managed-agents-2026-04-01`) when async tools are in use and the agent calls tools from scripts.

*Do permission policies still work when calls come from a script?*
Yes. A policy is applied call by call. A call that requires confirmation will not begin before you allow it, and only code that needs its result is left waiting.

*If I leave a call unconfirmed, is its outcome blocked?*
Not necessarily. The agent can achieve the same goal by other means while you are still deciding.

*What exactly am I approving?*
The call's input. Files, the shell's working directory and environment variables are not covered, and other calls can change any of them during the wait.

*Could a script approve itself?*
It can if its calls have use of the right credential, since a script can act with any credential available to its calls. For that reason, never give the agent a Developer API key or a Claude API access token. The AWS or Google Cloud credentials of a self-hosted worker carry the same danger, so tool calls should run with no access to them or to the cloud metadata server.

*Can I count on the agent to wait for a real "yes"?*
No. Results can include outside text such as emails, tickets or fetched pages, which an attacker may craft to redirect the agent (indirect prompt injection), and the agent might confuse that text with the result of an open call.

*Are my own messages safe from this?*
Only partly. Text relayed in a `user.message` event should say where it came from, yet some risk remains, and the `auto` permission policy can still treat it as your instruction.